**First time letting Claude control a machine, and I'm nervous. Can I make it stop and ask me before each step?**

Yes. The beta computer toolset in the Anthropic TypeScript SDK accepts a `confirm` callback, and a version that always defers to a person covers every call the driver runs:

```typescript
const desktop = new MyDesktop(display, {
  confirm: (ctx) => askUser(`Allow the "${ctx.member}" tool?`)
});
```

`MyDesktop` is your `BetaAbstractComputerToolset20260801` subclass and `display` is your desktop wrapper. You write `askUser` yourself, because the SDK asks no one on its own. `ctx.member` holds the tool's name, such as `left_click`.

Approval prompts aren't the whole safety story. Read the computer toolset's safety steps, which start with isolating the desktop in a dedicated container or VM, before you point the driver at anything except a throwaway machine.